**Reaching Anthropic when the network blocks direct traffic**

A logistics company wants Claude to query its shipment-tracking MCP server through an MCP tunnel in Claude Enterprise. The network team has a firm rule: nothing leaves the data center except through the company's outbound web proxy, and that proxy decrypts TLS traffic on the way out. The developer wonders whether the tunnel can work at all.

It can. Two parts of the tunnel stack, the setup component and the tunnel client, can connect to Anthropic through the network's HTTP forward proxy. A forward proxy that intercepts TLS is supported too.

One naming point avoids confusion in tickets and configuration reviews. The tunnel stack includes its own proxy, `mcp-proxy`. The company's forward proxy is a separate system, so the logistics deployment has both: the network team's forward proxy and the stack's `mcp-proxy`.